**Q: Our MCP server generates a skill's content on the fly. What goes in the skill's file list, and does it change if the client asks for the skill directly?**

Use the string `"dynamic"` in place of the array. According to SEP-2640 (the Skills Extension for MCP, created 2026-04-23), a skill whose content is generated dynamically carries `"resources": "dynamic"` in its entry. For other skills, the `resources` field is an array that gives each file's `uri`, `digest` and `size`.

The route makes no difference. The entry says `"resources": "dynamic"` whether a client finds the skill through `skills/list`, which enumerates the server's skills, or through `skills/get`, which returns one skill by URI. One consequence for hosts is that the `SKILL.md` of such a skill cannot be digest-verified.